**Getting plugin instructions into Claude's context**

A Claude Code plugin that needs to give Claude instructions should carry them in a skill, since that is how a plugin includes text that loads into Claude's context. One file that doesn't serve this purpose is flagged during validation: `claude plugin validate` issues a warning if it sees it at the top level of the plugin, and Claude Code doesn't load it as context from there. That file is a root-level `CLAUDE.md`.